The initiating-coverage skill in Anthropic's anthropics/financial-services repository gives a reason for running its five equity research tasks one at a time: doing so "allows for better quality control and review at each stage." That explanation appears in the scripted reply for users who explicitly request all tasks together. The same reply says, "We're working on a seamless end-to-end workflow that will make this process more automated, but for now, we'll need to complete each task separately."